**If I blank out "Maximum content size in MB" on my Claude trace destination, does that mean no content gets sent?**

The opposite happens. With the field empty, the Claude API sends as much content as it allows. **Maximum content size in MB** is an optional setting on an OpenTelemetry destination that caps the content the API sends in each span. The Claude Console fills it in based on the **Provider** you select, and you should change it to fit what your observability platform accepts if that platform limits span size.

The field sits under **Advanced** in the **Traces** section and appears when **Span content** is **Full content**. The other **Span content** option is **Metadata only**.